**Q: Our agent seems to be doing its job. Why would a security guide spend a whole phase on measurement?**

Phase 8 of the agent implementation workflow in Anthropic's Zero Trust for AI Agents guide, titled "Measure what matters", argues that when agentic systems operate as black boxes, you cannot determine whether they are delivering intended outcomes or have been compromised and are serving attacker objectives. The guide treats visibility as three things: seeing what agents do, understanding why they do it, and receiving that information quickly enough to act. In its view, these factors determine whether a team catches divergent behavior early or faces catastrophic failure.